Smart reports are a Claude Enterprise feature that shows what a team gets done with Claude and what that work costs. Anthropic's Claude changelog announced that the feature is now generally available for Claude Enterprise. The entry files it under the department "IT and admins" and the account type "Enterprise". A report groups a team's work into workstreams and gives the spend, the deliverables and the points of friction.